`vault_credential.archived` is the Claude Managed Agents (beta) webhook event for an archived credential. It fires whether the credential was archived individually or was swept up when its vault, the collection of credentials for one end user, was archived. In the second case it comes with a vault-level event: archiving a vault emits `vault.archived` and also one `vault_credential.archived` event for every credential the vault contains.